Where a conversation gets shortened matters for its thinking blocks. If application code modifies earlier turns before sending them to the Claude API, all later assistant turns can have their thinking blocks invalidated. If the API does the editing, models with preserved thinking never see their thinking blocks invalidated by it. The API-side route is called server-side context management, and one form of it is context editing, a beta enabled by the `context-management-2025-06-27` header that clears content while the application's history stays unmodified.